Every Friday, Lucía, an operations analyst at a logistics company, asks Claude to rework the text of her status report and tidy the numbers in her tracking spreadsheet. Then she copies Claude's output back into Google Docs and Google Sheets, and does the same for the slides she presents on Monday.

The Google Workspace connectors remove that copy-and-paste loop. Connectors link Claude to outside services, and with the Google Workspace connectors you can edit Google Docs, Google Sheets and Google Slides live. All three formats in Lucía's routine are covered.

The Gmail connector she already has works on email, so it is not the tool for this job. To get started with live editing, she opens the support article "Use Google Workspace connectors" at https://support.claude.com/en/articles/10166901-use-google-workspace-connectors.